**How to get a custom subagent for code review or documentation in Claude Code**

Claude Code can delegate tasks to subagents, which are isolated assistants that each work in their own context window and send back a focused summary. You can have custom ones made for your own workflows, and the way to create one is to ask Claude to write it.

**Step 1: Pick the workflow.** Code review and documentation generation are two example workflows that suit a custom subagent. Choose the job that you want handled away from your main conversation.

**Step 2: Ask Claude to write the subagent.** Describe the job in plain language, and include the three design elements that make a subagent reliable: a structured output format, obstacle reporting, and limited tool access. A request for a reviewer could read:

> Write a custom subagent for code review. Give it a structured output format for its findings, have it report any obstacles that it runs into, and limit its tool access.

For documentation generation, change the job description and keep the same three elements in the request.

**Step 3: Delegate a task to it.** When the task is handed over, Claude Code starts a separate context window, the inputs go into it, and a summary is returned. Read that summary in your main conversation and continue from there.